# Decision Guide: Setting `batch_key` in `analyze_multiome`

The `analyze_multiome` function comes from the MultiVI reference of the scvi-tools skill in the bio-research plugin (anthropics/knowledge-work-plugins). It runs MultiVI, a deep generative model for paired RNA-seq and ATAC-seq data. Its optional `batch_key` argument names a batch column and is used at two points.

**When a batch column is passed**, highly variable genes (HVGs) are chosen by `sc.pp.highly_variable_genes` with `flavor="seurat_v3"`, `layer="counts"` and the batch key.

**When `batch_key` is left at `None`**, the function runs `sc.pp.normalize_total(adata_rna, target_sum=1e4)` and `sc.pp.log1p(adata_rna)`, selects HVGs on the transformed values, and restores `adata_rna.X` from `layers["counts"]` afterwards.

The second point is model setup, where the value is handed to MultiVI as the MuData object is registered before training:

```python
mdata = md.MuData({"rna": adata_rna, "atac": adata_atac})

scvi.model.MULTIVI.setup_mudata(
    mdata,
    rna_layer="counts",
    atac_layer="counts",
    batch_key=batch_key,
    modalities={"rna_layer": "rna", "batch_key": "rna", "atac_layer": "atac"}
)

model = scvi.model.MULTIVI(mdata, n_latent=n_latent)
model.train(max_epochs=max_epochs, early_stopping=True)
```

Once training finishes, the output of `model.get_latent_representation()` is saved as `mdata.obsm["X_MultiVI"]`. The pipeline then calls `sc.pp.neighbors(mdata, use_rep="X_MultiVI")`, `sc.tl.umap(mdata)` and `sc.tl.leiden(mdata)`. The reference's usage example treats the `sample` column as the batch and colors the UMAP by both cluster and sample:

```python
mdata, model = analyze_multiome(
    adata_rna,
    adata_atac,
    batch_key="sample"
)

sc.pl.umap(mdata, color=['leiden', 'sample'])
```

**When batch dominates the result**, the reference's troubleshooting table names strong technical effects as the cause. Its remedy is to ensure that `batch_key` is set.